# Glossary: terms behind workspace policies on Claude Platform on AWS

Claude Platform on AWS controls access with AWS IAM actions prefixed `aws-external-anthropic`. The terms below come up when restricting or provisioning workspaces.

**Feature lockdown.** A policy that denies `aws-external-anthropic:CreateBatchInference` and `aws-external-anthropic:CreateFile` on one workspace. It fits a workspace that handles Zero Data Retention (ZDR) data that must not persist server-side and that still needs synchronous inference. Only the workspace named in the policy is affected.

**Deny-only policy.** A policy whose statements all use `"Effect": "Deny"`, as the feature lockdown does. It grants nothing. A principal holding only the lockdown cannot even run synchronous inference.

**Companion Allow policy.** The grant attached next to the lockdown. Suitable choices include the managed policy `AnthropicInferenceAccess` or a custom policy that allows synchronous inference on a single workspace.

**Creation-only block.** The limit of the two-action lockdown. Getting, listing and deleting files remain undenied, as do getting, listing, canceling and deleting batches. A complete lockdown names each of those actions in the Deny.

**Account-scoped action.** An operation, such as `CreateWorkspace` or `ListWorkspaces`, that needs `Resource: "*"`.

**Provisioning policy.** A grant of workspace management actions to a CI/CD role. It is the lockdown's opposite in two respects. Its effect is `Allow`, where the lockdown uses `Deny` and depends on a companion. Its resource is `"*"` because it includes account-scoped actions, where the lockdown binds to one workspace ARN.

**Policy syntax and evaluation logic.** The rules for writing IAM policies and for how they are evaluated, described in the AWS IAM User Guide.

**Audit logging.** Its configuration is covered by the AWS CloudTrail User Guide.